**Q: We store user data keyed on the MCP session ID, and our OAuth code ties the PKCE verifier to it too. What replaces those?**

Both patterns appear in the survey cited by SEP-2567 (created 2026-03-11), the proposal that removes sessions from the Model Context Protocol. That automated survey covered a random sample of 1000 open source MCP server repos, classified by per-repo LLM analysis. Session-keyed application state was found in 2.5% of them, and it migrates to explicit handles (server-minted IDs that the model passes to later tool calls) or to the auth principal. Auth binding, meaning JWT claims or a PKCE verifier keyed on the session, was found in 0.5%, and it is replaced with a server-generated nonce or the token subject. Both categories use the session ID for application semantics.